`roleType` and `expirationSeconds` are the optional inputs of the backend token contract described in the Video SDK Token Contract Test Spec, part of the partner-built Zoom plugin for Claude. With `roleType`, a request shapes the role or permissions carried in the token's claims. With `expirationSeconds`, it overrides the token's TTL (time to live, or how long the token stays valid), though the override has to stay within the policy window.